**Decision guide for organization admins: where to go after Claude Code 2.1.277**

Claude Code 2.1.277 (September 18, 2026) moved, renamed or extended several things that admins manage. Find the situation that matches yours.

**You want the organization to use an environment you built for yourself.** In Claude Code on the web, admins gained the ability to share a personal environment with the organization. On Team and Enterprise plans the environment picker was also divided into Personal and Organization sections.

**You need to edit an organization environment.** Go to Admin settings → Cloud environments. On Team and Enterprise plans, opening an organization environment from the Code tab started showing a read-only summary, so changes cannot be made there.

**You cannot find the admin Claude Code setting called "Web".** It was relabeled "Cloud sessions". The redundant read-only Mobile row beneath it was removed.

**A member reports that Fable is greyed out in `/model`.** Review your organization's settings. The `/model` command lists models, and from 2.1.277 Fable always appears there on the Anthropic API. It is greyed out only when the organization's settings disable it.

**Your Pylon connection has to use the EU host.** Open the Pylon credential preset in your Claude Tag access bundle. With this release the preset was changed so that admins can point it at Pylon's EU host.

The first three cases belong to Claude Code on the web, the fourth to Claude Code on the Anthropic API, and the last to Claude Tag.